**Fallback rules for `connection_status` and `last_revoked_reason.type`**

`connection_status` has two cases that a parser maps to unknown: the value is `null`, or its `type` is one the code doesn't recognize. `last_revoked_reason.type` has a different fallback, where an unrecognized value is handled as `other`. These rules apply to code and agents that read a customer's status with `GET /v1/user_profiles/{id}` in Linked billing. The feature is part of Claude Platform OAuth, a Beta Service whose endpoints, parameters and behavior can change.